B3 is an example of an OpenTelemetry propagator that needs a companion when an application links its traces to Claude API spans through the Anthropic SDK. The SDK relies on the application's propagator to write the `traceparent` header, which the Claude API reads for trace context. With B3 or any other non-W3C propagator, add the W3C trace context propagator alongside it. The header's sampled flag follows the application's sampler.